A florist's ordering assistant has a savings table with two columns, idea and amount, and readers keep asking which ideas are risky and where the amounts came from. The shortlist in a Claude API cost-optimization report answers both questions through its required columns:

```
Lever | Type (free win / tradeoff) | Savings ceiling | Data source (measured / usage logs / code estimate)
```

`Type` marks a lever as a free win, which lowers cost without lowering output quality, or a tradeoff, which exchanges cost for intelligence. Prompt caching is a free win, and lower `effort` is a tradeoff. `Data source` says whether the figure was measured, taken from usage logs, or estimated from the code. `Savings ceiling` is stated in the unit tier that the data supports. Rows are sorted by that ceiling and captioned "ranked by savings ceiling, not application order."